Each developer at a landscape-design firm pastes the same planting-plan procedure into their own Claude integration by hand, and a correction has to be passed from desk to desk.

Packaging the procedure as an Agent Skill, a directory with `SKILL.md` and any bundled files, and uploading it through the Skills API replaces the pasting. The Skills API offers endpoints for upload, versioning and management. Its distribution is scoped to the workspace, so one upload makes the Skill available to every workspace member.

Three cautions apply. On Claude Models on Google Cloud (Anthropic managed), sharing works differently, so the workspace rule should not be assumed there. A Skill uploaded through the API does not show up on claude.ai or in Claude Code. And because requests that omit `version` run the latest upload from any member, the firm's production requests should pin a specific version.